**Five things a sample PR checklist verifies**

Five checks appear in the sample pull request checklist that the claude-code-setup plugin's skills reference provides. A reviewer confirms that tests were added for new functionality, that no console.log statements remain, that error handling includes user-facing messages, that API changes are backwards compatible, and that database migrations are reversible. The list is written as Markdown checkboxes under the heading "PR Checklist". It is the `checklist.md` file that accompanies the example `pr-check` skill in the anthropics/claude-plugins-official repository.